**Budget memo: the traffic that `preserved-thinking-migration` sends**

A team lead who approves API spend should know which parts of `/claude-api preserved-thinking-migration` reach the network. The command belongs to the `claude-api` skill in Claude Code. A developer runs it from the repository that builds the application's requests, and it finds and fixes code that edits the history in front of `thinking` blocks.

```text
/claude-api preserved-thinking-migration
```

*Test requests.* The Scope step first checks whether the integration is affected. It then sends three test requests to confirm that the API reports an edit made on purpose.

*Captured sessions.* The Find step captures a few of the team's own multi-turn sessions and diffs each request against the next one. The result is a list of every place where the code edits the prefix, meaning the `system` prompt, `tools` and earlier messages.

*Replays.* The Measure step replays those sessions with `"drop_block"`. It reports which conversations lose `thinking` blocks, the turn at which they lose them, and the reason.

Both the test requests and the replays are real Messages API requests, charged at the model's normal rates. A replay asks for only a few output tokens. It also sets `tool_choice` to `none`, so none of the application's tools runs during a replay. Before sending these requests, the skill states the cost and asks for approval.

Projects that have an eval get one more result. The skill compares eval scores and token usage with dropped `thinking` blocks and without them.